**`.github/workflows/claude-security.yml`: triggers and permissions**

`.github/workflows/claude-security.yml` is the file name for the sample pull request review workflow of the Claude Security plugin for Claude Code. It runs on five `pull_request` types and needs three permissions. The `ready_for_review` type must stay, because drafts pass with no scan, so a draft must be scanned when it is marked ready.

```yaml
on:
  pull_request:
    types: [opened, synchronize, reopened, ready_for_review, edited]

permissions:
  actions: read
  contents: read
  pull-requests: write
```